**I'm moving a long-running agent from Claude Opus 4.7 to Claude Opus 5.6 and I'm curious whether there's something new to experiment with, beyond fixing what breaks.**

Try task budgets. They are a beta feature, and the Claude Opus 5.6 migration checklist suggests trying them for agentic work. The suggestion covers Messages API code coming from Claude Opus 4.8, Opus 4.7, Opus 4.6, Opus 4.5 or Opus 4.1. Don't confuse them with thinking budgets, which appear in a separate step: Claude Opus 5.6 rejects thinking budgets, and code coming from Claude Opus 4.6, 4.5 or 4.1 replaces those with an effort level.